A model that is missing or greyed out when choosing a Claude Code model on claude.ai or in the Desktop app can be one that the organization's allowlist excludes. Administrators shouldn't take that appearance as proof that the restriction is enforced, because it exists only to help users see what they can choose. What restricts a session is the `availableModels` list delivered to it through server-managed settings, MDM or a managed settings file, and not the model picker.